"What's the cap we accept from vendors" is how a buyer is asked about caps during setup of the Commercial Counsel plugin, while a seller hears "what's the cap we offer." When only one side is chosen, the answers from Part 2 go to the matching subsection of the practice profile, `### Purchasing-side playbook` or `### Sales-side playbook`, and the top of `## Playbook` gets `**Active side:** purchasing` or `**Active side:** sales`. The other subsection stays marked as not configured and points to `/commercial-legal:cold-start-interview --side <side>`. Anthropic's `cold-start-interview` skill for `commercial-legal`, in anthropics/claude-for-legal, lays down this handling.